A podcast production tool asks Claude to prepare episode briefs from background reading. The developer wants a visible to-do list for the job but doesn't know how to write it so that the list and the detailed directions fit together.

The workflow checklist pattern for Agent Skills, which are instruction folders built around a `SKILL.md` file, has three parts in order. An instruction to copy the list comes first. A code block of unchecked items follows. After that, each step gets a bold heading with its instructions.

````markdown
## Episode brief workflow

Copy this checklist and track your progress:

```
Progress:
- [ ] Step 1: Read all source documents
- [ ] Step 2: Identify key themes
```

**Step 1: Read all source documents**

Review each document in the `sources/` directory. Note the main arguments and supporting evidence.

**Step 2: Identify key themes**

Look for patterns across sources.
````

Claude copies the block into its response and checks items off while working through the steps.